# Comparing `APIKeyType` and `APIKeyCreatedBy` in the Claude API

The Claude API's organization API key reference defines two types that look alike because they share the strings `"service_account"` and `"user"`. They answer different questions.

| | `APIKeyType` | `APIKeyCreatedBy` |
|---|---|---|
| Question answered | What type of API key is this? | Which actor created the object? |
| Form | One of four string values | An object with two fields |
| Values | `"legacy_admin"`, `"legacy_workspace"`, `"service_account"`, `"user"` | `type` is `"service_account"` or `"user"`; `id` is a string |

`APIKeyType` classifies the key itself. Its two `legacy_` values, `"legacy_admin"` and `"legacy_workspace"`, have no counterpart in `APIKeyCreatedBy`.

`APIKeyCreatedBy` describes the creator. Its `type` field gives the kind of actor, and its `id` field holds the ID of that actor as a string.

A second distinction concerns where key information is viewed. The Admin API's Retrieve API Key endpoint returns information about one key in the organization, found by its ID:

```
GET /v1/organizations/api_keys/{api_key_id}
```

Calling it takes an Admin API key. Its intended use is managing keys programmatically, and it never returns the secret value of the key. People who want to view their own API keys, or create them, use the API keys page in the Claude Console.